**I've been on call for years, so I'm curious. When the AWS Agents for DevSecOps plugin looks into a production problem, it pulls from the monitoring tools I've already hooked up, right?**

Yes, that's right. The AWS Agents for DevSecOps plugin for Claude Code investigates production incidents by querying logs, metrics and traces across the observability tools you have connected. Those three kinds of telemetry are what it draws on during an investigation. Incident response belongs to AWS Ops Agent, one of the two agents behind the plugin. You start an investigation with a conversational prompt, for example "Investigate why my service is returning 500 errors", and you don't need to leave your editor to do it.